Imani configures a sandbox for an agent that runs deployment scripts. Its credentials come in awkward forms: one is a JSON Web Token, one sits inside a longer environment variable, and the AWS calls are signed requests. She has been writing wrapper scripts for each case.

Version 0.3.224 of the Claude Agent SDK for TypeScript added sandbox credential-masking fields to `Settings`:

- `decode: 'jwt'`, used with `maskClaims`.
- `extract` and `onExtractNoMatch`, set on `envVars`.
- `awsPairs` and `sigv4`, for AWS SigV4 re-signing.

Imani can look to `decode: 'jwt'` with `maskClaims` for the token, to `extract` and `onExtractNoMatch` on `envVars` for the environment variable, and to `awsPairs` and `sigv4` for the signed AWS calls. Her project needs 0.3.224 or later for these fields to be in the `Settings` type.